**Q: Is there an Anthropic example anywhere that shows how to get dependable JSON out of Claude just by wording the prompt well?**

Yes. The Claude Cookbook has a recipe titled "Prompting Claude for 'JSON mode'", written by Alex Albert and published on March 3, 2024. Its subject is prompting techniques that produce reliable JSON from Claude without constrained sampling. The recipe demonstrates pulling JSON out of a reply with string parsing, prefilling the assistant's response, and wrapping each JSON item in named tags. One caution applies: the prefill examples run on the legacy model `claude-haiku-4-5`, since current Claude models reject prefill with a 400. If you need output guaranteed to match a schema on a current model, use structured outputs (`output_config.format`).